**Unified findings scored on a company's own thresholds**

A security gap and the contract clause that is missing alongside it belong in a single finding, and a vendor's risk tier should come from the company's own limits on data sensitivity and access. Claude Cowork delivers both when the prompt is worded for it. Name the SOC 2 report, questionnaire, data processing agreement (DPA) and master services agreement (MSA) together to get the cross-reading. Add "against our risk framework" so that the framework file in the folder drives the tier and the go/no-go.